A hiking-guide app keeps one agent conversation going for a whole season: the agent updated hundreds of trail descriptions early on, then handled many follow-up requests. Now the developer wants the plan behind that first big job and wonders whether asking will still work.

The session's events hold a warning sign. In Claude Managed Agents (beta), an agent prints the workflow of a dynamic workflow run from its own context, since the Claude API returns it on no stream or endpoint. After an `agent.thread_context_compacted` event on the primary thread, the agent may no longer have the workflow it started the run with, so the paid request to print it may fail.

Rerunning the trail job won't recover it, because a new run has a new workflow. The fallback is the run's `workflow_run.created` event plus what each thread was given at its start.